**Q: Reviewing a teammate's Python Streamlit front end for our Claude support bot. The display loop slices with `[2:]` and has an `isinstance` check. Are both needed?**

Yes, each one hides something different. The loop matches the one in Anthropic's customer support agent guide:

```python
for message in st.session_state.messages[2:]:
    # ignore tool use blocks
    if isinstance(message["content"], str):
        with st.chat_message(message["role"]):
            st.markdown(message["content"])
```

The slice skips the two seed messages at the start of the history: a user turn holding the task instructions and the assistant's "Understood" reply. The type check filters out tool use. When Claude asks for a tool, such as a quote calculator, the app stores that turn and the `tool_result` turn as lists of content blocks, while ordinary chat turns are strings. Rendering only strings leaves customers with the readable conversation.